`"type": "limited"` selects the deny-by-default network policy of a Claude Managed Agents environment, the reusable template for session containers. Three fields can accompany it, and a fully populated block reads:

```json
{
  "networking": {
    "type": "limited",
    "allow_package_managers": true,
    "allow_mcp_servers": true,
    "allowed_hosts": ["api.example.com"]
  }
}
```

None of the three is required. `allow_package_managers` and `allow_mcp_servers` are booleans that default to `false`, and `allowed_hosts` is a list of hostnames. A developer includes only the fields that the job calls for.